**Q: I like the `messages.parse()` helper. Does it cope with broken output, and can I keep it once I add server tools?**

In the Python and TypeScript SDKs for the Claude API, `messages.parse()` validates a structured output response against your schema. Bad output surfaces in two ways: cut-short JSON makes the method raise an error, and empty `content` leaves `parsed_output` null. Claude Opus 5.6 and Claude Sonnet 5.6 can produce either one with `stop_reason: "schema_enforcement_failed"`, so handle both.

With server tools, switch methods. The helper reads the first `text` block, while the JSON should be read from the last one. Call `messages.create()` with `output_config.format`, check `stop_reason`, and at `end_turn` parse the last `text` block yourself.